Four blocks of content, always in the same sequence, tell a plant where its nonconformance reports stand in Claude for Manufacturing. A reader meets the counts first (open, overdue, awaiting approval), which are printed from the records and backed by example rows underneath. A table of open items follows, then flags for recurrences and supplier-caused problems. Closed items, with the date each one closed, are folded into a collapsed `<details>` element at the end. Below the banner, this sequence makes up the plugin's Quality Register.